**Is archiving a memory store its own call, separate from deleting it?**

Yes, the Claude API beta reference lists them as two operations, each with its own method and path:

```
POST /anthropic/v1/memory_stores/{memory_store_id}/archive
DELETE /anthropic/v1/memory_stores/{memory_store_id}
```

The first is Archive a Memory Store, a POST request to the store's path with `/archive` appended. The second is Delete a Memory Store, a DELETE request to the store's path with nothing appended. Both identify the store by `memory_store_id`. A POST to the store's path without the `/archive` suffix is a third operation, Update a Memory Store, so the suffix matters when archiving is what you intend.